# Two ingredients of cost per task on the Claude API

What a task costs on the Claude API depends on how many tokens the model consumes and on what each kind of token costs. The two can move in opposite directions, so they are best examined separately. Anthropic's runs on a 478-problem subset of SWE-bench Pro, a coding benchmark, illustrate both. Scores on that subset are not comparable to the public leaderboard.

**Price can outweigh volume.** Claude Sonnet 5 uses more tokens per task than Claude Sonnet 4.6, yet it came out cheaper. Its lower per-token price more than offsets the additional tokens.

**One line of the price list can carry the change.** A cache read is input that prompt caching serves from a prompt stored earlier, and its price differs by model. Claude Sonnet 5.5 matches Claude Sonnet 5 on every price except this one, which is halved. Sonnet 5.5 cache reads are $0.10 USD per million tokens, down from a launch price of $0.20 USD. Claude Opus 5.5 has lower token prices than Claude Opus 5, and the largest reduction is again on cache reads. The cheaper cache read also explains most of the saving measured for Claude Fable 5.1 in the upgrade comparison.

**Volume depends on effort as well as on the model.** Effort is a level chosen per request that trades cost for intelligence. Set to `low`, Claude Opus 5.5 did less work on each task than Claude Sonnet 5.5 at its default of `high`. It produced a little over half as many output tokens as Sonnet 5.5 and made a little over a third as many cache reads.